"At least one" is the strongest size requirement that an array can carry in a schema for Claude structured outputs. Demanding a pair of coordinates this way fails with a 400 error from the Claude API:

```json
{ "type": "array", "items": { "type": "number" }, "minItems": 2 }
```

No other array constraint can stand in for it, because all of them are rejected too. The single supported one is `minItems`, set to 0 or 1. Claude 5.5 and earlier models have some rules and limits of their own.